Watching her usage climb, a postdoc interrupts a long run and restarts it asking for fewer rounds. She wonders whether the new number will take effect.

It will not. In a run of `/math-proof:siege` (math-proof plugin for Claude Code), setup writes `state.md` in the run directory. It records the protocol name, math-proof siege; the seven settings in force (ESC_ROUND, WAVE, WAVE_DEEP, MAX_ROUNDS, MIN_ROUNDS, REFINE_STEPS and MAX_COMMIT), marking any that the invoking message overrode; and the current phase, which starts as "phase: round 1 plan, attempt 1". On a resume, the recorded values govern. If she adds `MAX_ROUNDS=8` to a run recorded with 14, the limit stays 14. She receives one line saying the recorded settings govern this run. It is a notice sent with the next tool call, and the run does not stop.